When the latest version of a stored agent is what a Claude Managed Agents coordinator (beta) should delegate to, no wrapper object is needed on its roster, the list of agents it may task. Writing the ID alone is enough, whether as a literal like `"agent_abc123"` or as the `id` attribute of an agent created earlier. This form is the string shorthand, one of the entry shapes that `subagents.predefined_agents` accepts. In the Python SDK, with `reviewer` as the existing agent:

```python
"predefined_agents": [reviewer.id]  # bare string: latest version
```